**Sampling fields on Claude Mythos Preview and Claude 4.7 and later**

`temperature` and `top_p`, the sampling fields of a chat completion request, are restricted for these models in Claude's OpenAI SDK compatibility layer. On Claude Mythos Preview and on Claude 4.7 and later models, the layer returns a 400 error for any `temperature` under 1 and for any `top_p` that is not `0.99`. The recommended handling is to omit both fields from the request.